For Claude Tag session transcripts, which the Compliance API lists among sessions in the cloud, there is no default retention period; your organization controls their lifetime. Three actions delete them: removing a channel, deleting the channel in Slack, and disconnecting a Slack workspace. The Compliance API cannot return a transcript after any of these. If you must retain them, export them to your own archive as you ingest them.